Hoping to cut token counts, the developer of a grant-finding assistant for nonprofits removes raw search content from her API responses. The responses get shorter, but the reported token usage stays where it was.

She used this setting on Claude's web search tool in the Messages API, which requires `web_search_20260318` or later:

```json
{"type": "web_search_20260318", "name": "web_search", "response_inclusion": "excluded"}
```

The value `"excluded"` drops nested search blocks that a completed code execution call in the same response consumed. Token usage is unaffected, because Claude reads the code's output rather than those blocks.

The token reduction on search-heavy requests comes from dynamic filtering, available on `web_search_20260209` and later, where Claude's code filters results before they reach the context window. The `response_inclusion` setting changes only what the response carries back to her application.